Fast mode has requirements that some agents must be updated to meet when self-hosted Claude Managed Agents is upgraded from 0.16.0 or earlier. This covers agents that use it with Claude Opus 4.8, or with any model on Amazon Bedrock, Microsoft Foundry, or a `bedrock-invoke` model gateway. Without the update, existing agents run at standard speed with no error. You also can't save such an agent or override a session's model with fast mode.